### `tool_runner(..., stream=True)` compared with a manual loop

`client.beta.messages.tool_runner(..., stream=True)` is one of two ways to combine streaming and tools in the Claude API's Python SDK. This beta helper runs the tool loop and hands back a stream for every turn. The alternative is a manual loop, in which the application opens `client.messages.stream(...)` for each turn and handles tool calls itself. That hand-written pattern is reserved for code that does not use the tool runner and still needs per-token streaming with tools.